# Smoke test before launch: verifying an Azure VM's path to the Claude API

This test suits a VM or VM Scale Set that will reach the Claude API by Workload Identity Federation (WIF), the scheme in which a token from Microsoft Entra ID is exchanged for an Anthropic one. It assumes that a managed identity is attached and that the Claude API audience is registered in the tenant.

**Check 1: Azure issues a token.** From the machine, request a JSON Web Token (JWT) from the Azure Instance Metadata Service (IMDS). The address is `http://169.254.169.254/metadata/identity/oauth2/token`, the request uses `api-version=2018-02-01`, and it carries the header `Metadata: true`.

**Check 2: the token is v2.0.** Decode the payload and compare it with this shape:

```json
{
  "iss": "https://login.microsoftonline.com/<TENANT_ID>/v2.0",
  "sub": "9f8e7d6c-1a2b-3c4d-5e6f-...",
  "aud": "<APP_ID>",
  "oid": "9f8e7d6c-1a2b-3c4d-5e6f-...",
  "tid": "<TENANT_ID>",
  "azp": "<IDENTITY_CLIENT_ID>",
  "ver": "2.0",
  "exp": 1775527120
}
```

Entra produces this format when the audience app registration has `requestedAccessTokenVersion` set to `2`, and Anthropic's Entra setup is written for it. Should `ver` read `1.0`, which can happen with an older registration that was reused, the claim names and values will differ from the sample. Resolve that before going further.

**Check 3: Anthropic accepts the exchange.** With the issuer, service account and federation rule configured in the Claude Console, send the JWT to `POST /v1/oauth/token`. A successful exchange yields a short-lived access token with the prefix `sk-ant-oat01-`.

**Check 4: Claude answers.** Make one Claude API call authenticated with the Anthropic access token. The Entra JWT serves as input to the exchange, and the `sk-ant-oat01-` token is the credential for the call itself.